Code that reads a single `tool_use` block out of every Claude response needs a guarantee that one, and only one, is present. In Python, `client.messages.create` provides it through type `any` plus the flag that blocks parallel calls. The model has to support forced tool use, since others refuse `any` with a 400 error. Claude Opus 5 (`claude-opus-5`) has that support. Here `tools` is a list of tool definitions and `messages` is the conversation:

```python
client = Anthropic()

response = client.messages.create(
    model="claude-opus-5",
    max_tokens=1024,
    tools=tools,
    tool_choice={"type": "any", "disable_parallel_tool_use": True},
    messages=messages,
)
```